**Zoom Cobrowse Compared: Two Roles and Two Distribution Patterns**

The Cobrowse preflight runbook in the partner-built Zoom plugin (anthropics/knowledge-work-plugins) asks developers to confirm two distinctions: who does what in a session, and how the integration is distributed.

*Roles*

| | Customer | Agent |
|---|---|---|
| Identifier | `role_type=1` | `role_type=2` |
| Part in the session | Starts it | Joins it |
| Relation to the PIN | The customer SDK event `pincode_updated` supplies it | Must join with that same PIN |

A demo that collapses these two into one generic role should expect broken join behavior, the runbook warns. The PIN row matters as well: `pincode_updated` is to be the only source of the PIN that users see, and provisional or debug PIN values held in backend records should stay off the screen.

*Distribution patterns*

| | CDN path | npm path |
|---|---|---|
| Makeup | Customer SDK plus a Zoom-hosted agent desk iframe | Custom integration |
| Custom PIN control | Not listed for this path | Requires BYOP mode |

On the CDN path, the agent desk is an iframe that Zoom hosts, paired with the customer SDK. On the npm path, the developer builds a custom integration, and BYOP mode is the condition for controlling the PIN in a custom way. The runbook's warning here is that flow mismatches happen when a team uses the npm agent integration without BYOP expectations.